**zoom-erp-chatbot-sample**

zoom-erp-chatbot-sample (github.com/zoom/zoom-erp-chatbot-sample) is an official Zoom Team Chat sample application. According to the Team Chat samples reference in the Zoom plugin for Claude, it is an Enterprise Resource Planning (ERP) integration with scheduled alerts. Its four key features are Oracle ERP API integration, notifications scheduled with cron, approval workflows and threaded conversations. The reference recommends it for enterprise integrations and workflows.